**"Describe the agent you want": how much do I say?**

*The Claude Managed Agents onboarding asked me that. I was expecting a long form about tools and models, so I'm unsure what counts as a good answer.*

Cover two things: what the agent should do, and what kicks it off. The trigger is a person, an event or a schedule. For example: "Every Monday, on a schedule, summarize last week's Linear issues into a spreadsheet."

Answer in full, because nothing gets configured until you have. Your description stands in for the long form. The agent config (tools, skills, model, system prompt) is drafted from it and shown to you as a proposal with suggestions inline. If real gaps remain, you get at most one batched follow-up.